**List Slack Channels needs the workspace filter**

List Slack Channels, part of the Claude Tag API (beta, for Claude Enterprise organizations), requires the query parameter `slack_workspace_id`. Add `slack_channel_id` to look up one channel. Both values are Slack's own IDs. List Slack Workspaces does the same job for a workspace with `slack_workspace_id` alone. When a request includes all of its lookup parameters and returns one item, the channel or workspace is set up, meaning Claude Tag holds a settings record for it, and you have found its Claude Tag API ID.